**Finding C++ code for real-time speech-to-text with Zoom on Windows**

A developer who wants real-time speech-to-text in a Windows application built on the Zoom Video SDK has two places to look. Zoom's own repository at github.com/zoom/videosdk-windows-rawdata-sample holds the official sample, `VSDK_TranscriptionAndTranslation`. That sample is cited by a second resource, a C++ example in the partner-built Zoom plugin within Anthropic's knowledge-work-plugins repository on GitHub. The plugin's example is titled "Live Transcription".